**Questions and answers about the limits of analytics chat in Claude**

Analytics chat is the part of Claude's analytics dashboard where you type questions about your organization's usage and Claude returns charts and summaries. It is available on the Enterprise plan.

*Can I use it as a general Claude conversation?*
No. It handles only questions about your organization's usage data. When you ask about something unrelated, Claude suggests starting a regular conversation instead.

*Can I upload a spreadsheet, or have Claude search the web there?*
File uploads, web search, and connectors are all unavailable in analytics chat.

*Can it compare my organization with another one?*
Cross-organization comparisons aren't available. Every result is scoped to the organization that you are signed into.

*I asked "Who are our top spenders?" and got only 20 names. Is something broken?*
That is the expected behavior. User-level results are capped, so queries that list individuals return up to 20 users at a time. Top spenders, inactive seats, and least active users are examples of such queries.

*Why can't I find the Analytics Chat tab?*
Two things have to be true: your organization must be on the Enterprise plan, and your account must have access to the analytics dashboard. Confirm both. If you are an admin and the tab still does not appear, your Anthropic account team is the contact.